**I was halfway through hooking up Gmail to Claude when Google's permission screen mentioned sending email. I thought this thing only read messages and wrote drafts. Should I be worried?**

The screen is accurate. Google's OAuth page mentions email sending permissions because Claude's Gmail connector can send, reply to, and forward emails as well as read and draft them. By default, when you are not in Auto mode (the mode in which actions can run without a prompt), Claude asks for your explicit approval before each send, reply, or forward. On Team and Enterprise plans there is one more control: owners decide whether members may let these actions run without being asked every time.